A staff engineer has to restructure the order-processing layer of an online shop, and a mistake would break checkout. He uses Claude Code daily on Sonnet, the recommended default, and wonders whether this job calls for something else. It does: in Claude Code, Opus is the model best suited to large-scale refactors, complex debugging, architecture decisions, and high-stakes changes. He types `/model` and picks Opus, which he can do in the middle of a session.

Leaving Opus on for everything is the mistake to avoid, since using it for something trivial like fixing a typo burns compute. After the restructuring, he can run `/model` again and return to Sonnet for everyday feature work and bug fixes, or choose Haiku for formatting and mechanical edits.